Lamar maintains an open-source charting library and is planning two automations with the Claude Agent SDK for Python. The first summarizes recent commits in the clone on his laptop. The second triages issues and watches build results online. The two server names that he has found sound alike, and he is unsure which goes where.

They cover different ground. Both are MCP (Model Context Protocol) servers, which supply an agent with tools. The Git MCP server (`mcp_server_git`) is for local Git operations: its 13 tools examine history, check file changes, create branches and make commits, so it fits the first job.

The official GitHub MCP server is for full GitHub platform integration. Its 100-plus tools reach issues, pull requests, CI/CD workflows and code security alerts, and they can automate workflows that would otherwise take multiple manual steps. It fits the second job and requires Docker and a GitHub Personal Access Token.